**Acting after Claude Code compacts a conversation**

Logging the summary from each compaction, or bringing some external state up to date with it, requires a hook that runs when compaction has already finished. In Claude Code, that event is PostCompact. It is meant for side effects rather than decisions: these hooks carry no decision control, and two JSON output fields, `systemMessage` and `continue`, are thrown away when a PostCompact hook emits them.